A design operations lead at a university announces new reusable layouts in a staff newsletter. She often learns about them late, because departments release them to the whole organization without telling her.

Her developer can feed the newsletter from the Compliance API. The `design_project_published` activity (object `DesignProjectPublished`) records that a Claude Design template or design system was published, which makes it discoverable by everyone in its organization.

```http
GET /v1/compliance/activities?activity_types[]=design_project_published
```

The record names the item in `design_project_id`, and its optional `project_type` is "template" or "design_system". The similarly named `design_project_artifact_published` is a separate event: it covers project content published as a claude.ai artifact, so it is the wrong filter for this newsletter.